**Worked example: reading a pitch for Anthropic shares**

A person receives this message on a messaging app from someone they have never dealt with:

"You can't invest in Anthropic directly, but invest with us and we'll get access for you. Our allocation is exclusive and closes Friday. Send payment in cryptocurrency and we will send your Anthropic stock certificate."

Each part of the message matches a warning that Anthropic has published.

The contact was unsolicited. Anthropic flags unrequested offers of its shares that arrive by email, social media or messaging apps.

The opening sentence is the typical pitch of funds that claim indirect access to Anthropic stock. According to Anthropic, those funds most likely depend on mechanisms that try to circumvent the transfer restrictions in its bylaws, under which a sale or transfer without Board of Directors approval is void.

"Exclusive" and the Friday deadline are two more signs. Claims of "exclusive" or "limited-time" access and pressure to invest quickly both call for caution.

The payment method is hard to trace. Cryptocurrency, wire transfers and similar methods are on Anthropic's list of red flags.

The certificate offers no reassurance. Anthropic does not issue stock certificates to the general public. Scammers sometimes produce fake certificates to make a purported investment look real, and anyone who provides you with Anthropic stock certificates is very likely committing fraud.

The recipient can report the message to Anthropic. The company keeps an email inbox for concerns about people claiming to sell its stock or marketing access to its equity. That inbox is monitored only for emails related to stock inquiries.